Working out which funders to approach is one of the most time-consuming parts of applying for grants. Claude can do the initial search across four kinds of givers (foundations, companies, agencies and individual donors) and identify grants that are open for applications. Each funder's deadline and eligibility rules come with a citation to that funder's website, and any deadline or amount that couldn't be confirmed is flagged. Claude reads the shared documents first and asks its questions afterward. In Claude Cowork, this is /funder-and-grant-research from the Claude for Nonprofits plugin.